Two sister companies, a ski resort and a hotel group, share one platform developer. Both have Claude answering mentions in Slack threads, and she wants a single script that sets up Claude's instructions for new channels at either business. The feature is Claude Tag, and the Claude Tag API configures and audits it from code.

Two checks decide what her script can do. First, the Claude Tag API is in beta and is available only to Claude Enterprise organizations, so a company that isn't on Claude Enterprise can't use it at all. Second, an Enterprise organization with a restricted compliance configuration, such as zero data retention, can send only `GET` and `DELETE` requests.

Where the API is available, she needs a connected Slack workspace or Enterprise Grid, an Enterprise Admin API key, and `experimental-claude-tag-2026-10-21` in the beta header of every request. The SDK and the `ant` CLI send that header for her.